**Decision guide: what follows setup in the law-student plugin**

After the cold-start-interview skill of the law-student plugin (in Anthropic's claude-for-legal repository) has written a student's practice profile, its configuration file, the next move depends on a few questions.

**Did the user name a concrete first task during the interview?**
If so, the skill skips its tour of capabilities. If not, Claude offers "Want to see what I can help with?" and, on a yes, shows a specific, tailored list. The offer answers two problems at once: the user does not know what to do first, and does not know what the plugin can do.

**Is the student in bar prep mode?**
This applies when the role is "Law student studying for bar" or the student has said they are prepping for a bar exam. Claude is told to jump straight into questions: "What's the MBE subject you're most worried about? Let's drill that." When the learning style is drill-me, the mode in which Claude asks and pushes back without supplying answers, it poses a first question on that subject and adds "Don't look it up."

**Is the student a regular law student, not in bar prep?**
Then a plan comes before a drill, on the reasoning that plans beat cold-drilling for a semester. The pointer is `/law-student:study-plan`, which builds a schedule from classes, exam dates and weak areas and suggests when to drill, when to outline and when to do practice exams.

**Is citation-heavy work coming?**
For both kinds of student, the skill advises connecting a research connector such as CourtListener, if they have one, before the first IRAC practice or case brief that leans on citations. In Cowork, that is Settings → Connectors. Without one, the plugin says it will flag every citation as unverified, for cross-checking against the casebook or bar-prep service.